The Claude 4 Invite Contest, a referral drawing for four months of the Max plan, notified its winners by email once the contest period had ended. The notification came with instructions on how to claim the reward. Winners faced a deadline: they had to respond with the requested information within 72 hours.